**New to Google Cloud: what is "ADC" and which login types count?**

*Our team uses Workload Identity Federation in one place and GKE in another. Will the SDK client for Claude Models on Google Cloud (Anthropic managed) cope with both?*

Yes. ADC stands for Application Default Credentials, and the SDK client obtains its access token from it. Every credential source that ADC supports is usable:

- **Workload Identity Federation or service account impersonation:** configure these as for any other Google Cloud API.
- **Workloads on Google Cloud**, such as GKE, Compute Engine, or Cloud Run: the client picks up the attached service account automatically.
- **A service account key file:** put its path in `GOOGLE_APPLICATION_CREDENTIALS`.
- **Local development:** run `gcloud auth application-default login`.